A command-line tool that streams Claude API text can show a short notice for an overload while letting all other errors propagate. In Python, with the latest Anthropic SDK, the reading loop has to sit inside `try`, since the error can arrive while text is being consumed. The final `raise` keeps unrelated errors from being swallowed, and the class to catch is `anthropic.APIStatusError`.

```python
client = anthropic.Anthropic()

try:
    with client.messages.stream(
        model="claude-opus-5-6",
        max_tokens=1024,
        messages=[{"role": "user", "content": "Explain tides briefly"}],
    ) as stream:
        for text in stream.text_stream:
            print(text, end="", flush=True)
except anthropic.APIStatusError as e:
    if e.type == "overloaded_error":
        print("\nStopped by overload:", e.api_message)
    else:
        raise
```